A DevOps engineer maintains a dozen small TypeScript jobs that call Claude through Microsoft Azure. Each author invented a different variable name for the secret key, and a homemade helper now reads whichever one is set and hands it to the client.

The helper can go if the jobs use the name that the Anthropic SDK for Microsoft Foundry (`@anthropic-ai/foundry-sdk`) already looks for. This library reaches the Claude API via Microsoft Azure AI Foundry, and the `apiKey` option of its `AnthropicFoundry` constructor defaults to `process.env.ANTHROPIC_FOUNDRY_API_KEY`. When the key is stored in the `ANTHROPIC_FOUNDRY_API_KEY` environment variable, the option can be left out:

```ts
import { AnthropicFoundry } from '@anthropic-ai/foundry-sdk';

// apiKey defaults to process.env.ANTHROPIC_FOUNDRY_API_KEY
const client = new AnthropicFoundry({
  resource: 'example-resource', // your Foundry resource name
});
```